**.NET client for Claude: what are my ways to authenticate?**

*Starting a new C# project on the `Anthropic` package 13.0.0. Which properties do I fill in?*

Set at most one. In the C# SDK v13, which uses Claude API version `2026-10-21`, a client has a single credential, and it is one of three properties:

- `ApiKey`
- `AuthToken`
- `ClientOptions.Credentials`

```csharp
AnthropicClient client = new() { AuthToken = token };
```

An API key and an authentication token both go out in the `Authorization` header now, which is why they can't coexist. Setting a second credential throws an `ArgumentException`, though `null` doesn't count. Samples written for v12 may set `ApiKey` and `AuthToken` side by side; that version sent both, each in its own header, so don't copy them unchanged.